`always_allow`, `always_ask` and `auto` are the attributes of `permission_policy`, the setting that controls whether tool calls are auto-approved or require confirmation in the Anthropic Terraform provider's `anthropic_beta_bedrock_agent` resource. For the `glob`, `grep` and `read` tools of `agent_toolset_20260401`, each of the three has a nested schema that defines no fields, so there is nothing to set inside it.

```terraform
tools = [{
  agent_toolset_20260401 = {
    configs = [{ glob = { permission_policy = { auto = {} } } }]
  }
}]
```